**The GitHub connector in an "Ask the Company" agent**

The GitHub connector gives Claude in Claude Cowork the ability to read code, READMEs and CODEOWNERS. For an "Ask the Company" agent, which answers engineers' questions across internal systems, that material serves two kinds of question. One is "how does X work," and the other is "who owns X." You control the permissions and access Claude has through the connector.